Every Monday, a script at a contract-drafting company clones a partner's repository and copies one folder of agent instructions into the main project. `ant apply` (`ant` CLI 1.30.0 or later), the command that syncs Claude API resources from files, can fetch that skill itself. A skill is a directory with `SKILL.md` at its root, and a reference to one may be a GitHub URL shaped like `https://github.com/<owner>/<repo>/tree/<branch>/<dir>`:

```yaml
skills:
  - https://github.com/harbor-legal/shared-skills/tree/main/clause-check
```

The command downloads the directory and uploads it. It pins the skill to the commit it resolved, so later pushes to the branch are picked up only when you run `ant apply --upgrade`. If the partner's repository is private, set `GITHUB_TOKEN`. Directories in Anthropic's open-source skills repository, github.com/anthropics/skills, can be referenced the same way.